Devon is writing a thin wrapper function that edits his organization's registered encryption keys on the Claude API. He wants to know where the key's identifier goes, how long it may be, and which version header to send.

For the Claude API's Update External Key endpoint, the identifier travels in the URL. The path is `POST /v1/organizations/external_keys/{external_key_id}`, where `external_key_id` is a string holding the ID of the External Key, with a maximum length of 2048. An ID looks like `ekey_01SDCCSbTxrXDpWc1phhtcfK`. His wrapper can reject anything longer than 2048 before making the call. The `anthropic-version` header is an optional string on this endpoint; here he sets it:

```bash
curl https://api.anthropic.com/v1/organizations/external_keys/ekey_01SDCCSbTxrXDpWc1phhtcfK \
    -H 'Content-Type: application/json' \
    -H 'anthropic-version: 2026-10-21' \
    -H "Authorization: Bearer $ANTHROPIC_API_KEY" \
    -d '{}'
```